For later revisions, Anthropic's `k12-lesson-plan-creation` skill tells Claude to change `lesson.json`, the lesson content file, first. In a Claude Doc, Claude edits just the requested part. If part of the Doc reads differently from what Claude wrote, a person changed it, and Claude leaves it alone unless it is the part Claude was asked to change. On the Design canvas, Claude reads each affected artboard, keeps the teacher's edits, changes only what was asked, and never recreates the canvas.